A code quality lead fears that hundreds of agents translating files separately will each make slightly different choices, leaving a patchwork nobody notices until much later.

Anthropic's code migration process, described in its July 16, 2026 guide for Claude Code, is built so that this drift "has nowhere to hide." Two mechanisms do the work. First, reviewers cite the rule behind every finding. A violation therefore becomes an item in the work queue instead of a quiet divergence. Second, when an agent hits an edge case, the fix is turned into a rule that every subsequent agent follows. An odd case solved once in one file is then handled the same way across the rest of the port.